The second rank of severity in an eval audit report covers problems that add noise or limit how far results generalise, yet leave every conclusion standing. An eval here means a set of scored cases for comparing Claude models, prompts or configurations. Such problems are still reported, but they appear after the findings that make the numbers actively misleading, such as infrastructure errors scored as failures or a non-deterministic judge.